Four levels of consequence are available when community leaders decide that someone has violated the rules of the Claude Code Action community. Correction is first, Warning is second, Temporary Ban is third and Permanent Ban is fourth. Leaders follow these levels in determining their response. Together they form the Community Impact Guidelines in the Code of Conduct of Anthropic's GitHub repository anthropics/claude-code-action.